**New to Claude Managed Agents. If I only want to change my agent's description, do I need to resend the whole config? And how do I blank out a field?**

Send just what you want changed. An update through `POST /v1/agents/{id}` preserves every field you omit. The scalar fields, which are `model`, `system`, `name` and `description`, get replaced by the value you supply.

Clearing depends on the field. `system` (the system prompt) and `description` accept `null`, which empties them. `model` and `name` cannot be cleared that way, although you can replace them with new values.

This request body sets a new description, removes the system prompt, and leaves everything else alone:

```json
{
  "description": "Triages incoming bug reports",
  "system": null
}
```